**Q: Zoom Video SDK, Windows. What are the steps from my frames to what participants see?**

The Zoom plugin's Send Raw Video example, in Anthropic's knowledge-work-plugins repository, lays out the video injection flow in order. You start with your own video, which can come from a file, a camera or generated content. You convert it to YUV420, also called I420. Your class then receives a sender object through the `IZoomVideoSDKVideoSource::onInitialize()` callback. With that sender in hand, you call `IZoomVideoSDKVideoSender::sendVideoFrame()` to push frames into the session. After that, participants see your custom video. Two interfaces are involved: you implement `IZoomVideoSDKVideoSource`, and you call methods on the `IZoomVideoSDKVideoSender` that `onInitialize` hands you.